Someone who wants to know whether a support issue is still outstanding on the Epiq Access platform can put the question to Claude in ordinary words, for instance "Do I have any open tickets?" Checking support issues and seeing their status is one of the uses that the Claude marketplace on claude.com lists for the plugin named Epiq Access.